**`e.requestId` in a pane's `ui.render` hook**

`e.requestId` lets a Claude Code mod's `ui.render` hook tell which pane is being drawn. A pane is a sidebar beside the transcript in a wide fullscreen terminal, or a framed region above the prompt otherwise. Comparing `e.requestId` with the pane's `id` and returning `next(e)` on a mismatch confines the hook to its own pane. The mod opens that pane from a command by passing the same `id` to `$.ui.open`.

```javascript
on('ui.render', { component: 'Pane' }, async ($, e, next) => {
  if (e.requestId !== 'heat') return next(e)
  // return this pane's element tree here
})

// From a command:
$.ui.open({ id: 'heat' })
```